A solo developer ships a desktop chat app, and his users plug in community tool servers that nobody has touched in months. He hesitates to update the app's protocol support, fearing those older servers will stop working.

He can update. The compatibility matrix in Model Context Protocol (MCP) proposal SEP-2106 (Final, created 2026-01-06), which opens tool schemas to JSON Schema 2020-12, rates a post-SEP client as fully compatible with both new and old servers. An old server declares object-only schemas, meaning `type: "object"` with `properties` and `required`, and those schemas remain valid under the looser rules.

Users who keep the previous release of his app and connect to old servers notice nothing either, since the old-client, old-server pairing is unchanged. The one risky pairing in the matrix is a new server talking to an old client, where non-object results may break.